**Review comments on a draft rollout memo for Claude Enterprise**

An IT lead drafted a memo about "Restrict verified-domain connectors to your enterprise", the setting that lets only Claude accounts in the Enterprise organization connect supported services using an email address on a verified domain. A reviewer marked four lines.

**Draft:** "Any team member can switch this on today."
**Comment:** Access is narrower than that. On the Enterprise plan the setting is available to Owners, Primary Owners, and custom roles with the Identity & Access permission set to Manage. It also can't be turned on until the organization has verified at least one domain.

**Draft:** "Personal Claude accounts on our domain will be closed."
**Comment:** This describes domain claiming, which closes existing personal accounts on the domain and lets each person bring what they can into the Enterprise workspace. The connector restriction leaves Claude accounts where they are and only limits which of them can connect supported connectors with a verified-domain address.

**Draft:** "Every connector is covered."
**Comment:** Only supported connectors are, such as Gmail and Slack. Point readers to Organization settings > Organization and access for the current list. If a service that we rely on is missing, an admin can contact Anthropic's support team and request it.

**Draft:** "If you are blocked, open a ticket."
**Comment:** Give the direct fix first. A blocked person should sign in to the organization's Claude account and make the connection there. Contacting an admin is the step for people who have no Claude account in the organization and need access.